Whether an incident counts as open or closed depends on which of four states it is in: `active` or `stale` means open, while `mitigated` or `resolved` means closed. Only humans change the state in the fictional web shop's policy, where the Interview phase fixed illustrative windows of 24h quiet for a stale nudge (three-leg evidence required) and 72h for the handoff zombie list. These are the lifecycle rules of Anthropic's oncall-kit, spelled out in full in `templates/ONCALL.md`.